A greenhouse monitoring tool reads a device label from a binary socket and forwards it as a custom header whenever it asks the Claude API to summarize sensor readings. The label arrives as raw bytes, and for months the code passed it along untouched. On the first run after upgrading the `anthropic` Python SDK from 0.x to 1.x, the call raises an error.

This is a breaking change in 1.x: header values of type `bytes` now raise. Each such value has to be converted to a string with `.decode()` before it is used as a header:

```python
label = b"bay-7"

# Before
extra_headers = {"X-Device-Label": label}

# After
extra_headers = {"X-Device-Label": label.decode()}
```

During the upgrade, the developer checks all header values set in code, including those in `default_headers` and `with_options(default_headers=...)`, and decodes any that are `bytes`.